An application's own timing logs are the cheapest evidence in a Claude API latency profile. They hold a timestamp for each call and the `usage` object that goes with it, and for profiling, those per-call entries are rolled up per task. A task that makes six model calls therefore counts as one unit rather than six. Because the application has already recorded this data, analyzing it sends no new requests and is unbilled.